**Before I enable auto-pause for risk detection on our self-hosted Claude Managed Agents server: where's the switch, and what happens to work in progress when an agent gets paused?**

On the **Risk detection** page of the console, click **More actions**, turn on **Auto-pause**, and confirm.

A pause does three things to the agent:

- It stops all of the agent's running sessions.
- It blocks new sessions.
- It ends the sandboxes of all its sessions.

The third effect isn't reversed later. An administrator can click **Resume** on the agent's page, but resuming doesn't bring the sandboxes back. The next risk detection check can also pause the agent again.